`bedrock.NewStaticBearerTokenProvider` in the Anthropic Go SDK wraps an Amazon Bedrock bearer token, which is used in place of AWS credentials. Its result is assigned to the `BearerAuthTokenProvider` field of an `aws.Config`, and `bedrock.WithConfig(cfg)` hands that config to `anthropic.NewClient`, producing a Claude client for the `bedrock-runtime` endpoint.

```go
import (
	"github.com/anthropics/anthropic-sdk-go"
	"github.com/anthropics/anthropic-sdk-go/bedrock"
	"github.com/aws/aws-sdk-go-v2/aws"
)
// ...
	cfg := aws.Config{
		Region:                  "us-west-2",
		BearerAuthTokenProvider: bedrock.NewStaticBearerTokenProvider("your-bearer-token"),
	}
	client := anthropic.NewClient(
		bedrock.WithConfig(cfg),
	)
```